**How long helper-supplied headers last, and when they refresh**

Without any timing settings, Claude Desktop on 3P treats the headers that a managed MCP server's helper program returns as valid for 300 seconds, and it runs the helper again 60 seconds before they expire. An administrator can change both numbers on the server's `managedMcpServers` entry. The validity period is `headersHelperTtlSec`. The lead time before expiry is `headersHelperRefreshBufferSec`, which should be larger than the time the helper usually takes to run. Both values are counted in seconds.